**Briefing: access and limits for Claude Code routines**

*Status.* Routines in Claude Code were introduced by Anthropic on April 14, 2026, in research preview. A routine is an automation set up once and then run by a schedule, an API call or an event.

*Who could use them at launch.* Access covered Claude Code users on the Pro, Max, Ultra, Team and Enterprise plans. One condition applied: Claude Code on the web had to be enabled. There are two ways to create a routine, either by visiting claude.ai/code or by typing `/schedule` in the CLI.

*How usage is counted.* A routine draws down subscription usage limits in the same way that an interactive session does. Daily limits apply in addition:

| Plan | Routines per day |
|---|---|
| Pro | up to 5 |
| Max | up to 15 |
| Team and Enterprise | up to 25 |

Users who want to run more routines than these limits allow can do so with extra usage.

*An example of use.* Among the patterns Anthropic reported from early users is alert triage, an API routine, meaning one triggered by a call to the routine's endpoint. A team points Datadog at that endpoint. Claude then pulls the trace and correlates it with recent deployments, so that a draft fix is waiting before on-call opens the page.